**Which performance analyses does Claude handle with Cube?**

The Cube Software listing in the Claude marketplace names six kinds of analysis that Claude can perform through the Cube MCP server, which connects it to data in the Cube financial planning platform:

- budget vs. actuals
- forecast variance
- opex (operating expenses) by department
- revenue and margin by product
- headcount vs. plan
- cash burn

These appear under "Analyze performance," one of the capabilities that Cube groups under understanding what is happening in the business. According to the listing, Claude runs such analyses directly on the customer's governed Cube data.